Whenever a new model is announced, a computational biologist named Elif reads its public scores and still can't tell whether it would handle her analyses any better.

Claude Academy's "AI Fluency for Scientists (beta)" addresses this in its section "Set benchmarks for the progress that matters to you". New models come out often, and their public scores say little about one person's work. The section gives Elif a repeatable way to measure whether AI is getting better at the tasks she cares about, and it has her decide in advance what she will do when it is. She ends up with her own benchmark of five tasks. When the next model comes out, she runs it and can tell in minutes whether that model is better at her work.